A week before launch, Helen, who runs operations for a small logistics startup, asks what stops their dispatch agent's saved notes from filling the server's disk. The developer checks the code, which was adapted from the Claude Cookbook's Python sample handler, and finds that it writes whatever text it receives.

The agent uses the Claude API memory tool, `memory_20250818`. That tool is client-side: the application implements the storage, so limits on storage belong in the application's backend too. The sample handler guards against path traversal, meaning paths such as `../../etc/passwd` that escape the memory directory, but it sets no size limits. A production backend should add two: a cap on the size of each file and a cap on the total size of the memory directory. These caps come in addition to the path traversal check, which stays in place.